Before any application can call a Claude model through Microsoft Foundry, two things must exist, one nested in the other. Security settings and billing belong to the outer container, which Foundry calls a resource. The callable model instance within that container is known as a deployment. A single resource can hold several Claude deployments, and it has to be in place before the first of them is created.